The `sensitivityLabels` list in the entry for the local Microsoft 365 connector must be valid, or Claude Desktop on 3P rejects the entry during configuration parsing and the connector is missing from settings. The effect can reach further. If the entry with the invalid list was the only entry in `managedMcpServers`, the app also blocks the tools of every plugin's MCP servers until you fix the list. Check `main.log` for a line naming the dropped entry.